**`GET /v1/models/{model}` and permitted fallback models**

Retrieving a model on the Claude API shows which models it may fall back to under server-side fallback, the beta that retries refused requests on another model:

```text
GET /v1/models/{model}
```

Send this request with the `server-side-fallback` beta, such as `server-side-fallback-2026-07-01`, and read `allowed_fallback_models` in the result. Retrieve the model that your requests name, since each list belongs to the requested model. Some models, such as Claude Haiku 5.5, have no fallback models at all.